To stop a new history rewrite from shipping, make the build detect it. Keep one captured multi-turn conversation per traffic class and replay each against a Claude API model with preserved thinking, such as Claude Fable 5.1. These models require replayed thinking blocks to match the conversation that produced them, so a re-rendered system prompt or a trimmed old tool result shows up as a mismatch. The CI replay breaks the build on that mismatch when it runs with `prefix_mismatch_behavior` set to `"error"`.